Four tools come with the plugin that lets Claude answer questions about a person's published Elfcare health results. They are `get_results`, `get_image`, `get_marker_info` and `get_marker_history`, and every name begins with `get_`. Using the plugin involves connecting an account and consenting to read-only access. The set of four belongs to the Elfcare plugin, which is listed in the Claude marketplace.